**Is `x-api-key` mandatory when deleting a chat via the compliance endpoint?**

*Asked by a long-time API user:* I assumed `x-api-key` is always required and the version header is the one I can skip. Does that hold for `DELETE /v1/compliance/apps/chats/{claude_chat_id}`?

**Answer:** For the Claude API's Delete chat compliance endpoint, it is the other way around. Two headers are listed. `anthropic-version` is a string and is not marked optional, so include it. `x-api-key` is an optional string. A request can leave out `x-api-key` and carry the compliance API key as a Bearer token, with headers like these:

```bash
-H 'anthropic-version: 2026-10-21' \
-H "Authorization: Bearer $ANTHROPIC_COMPLIANCE_API_KEY"
```

Keep in mind that a successful call deletes the chat permanently.